Workload Identity Federation (WIF) is the authentication method of `setup init`, the MCP tunnels command on Claude Platform (research preview) that attaches to or creates a tunnel. The command reads these environment variables:

```
ANTHROPIC_FEDERATION_RULE_ID
ANTHROPIC_ORGANIZATION_ID
ANTHROPIC_WORKSPACE_ID          (optional)
ANTHROPIC_IDENTITY_TOKEN_FILE   (or ANTHROPIC_IDENTITY_TOKEN)
```

For the identity token, exactly one of `ANTHROPIC_IDENTITY_TOKEN_FILE` and `ANTHROPIC_IDENTITY_TOKEN` is to be set, never both.